**Can I configure risk detection with env vars on Kubernetes?**

*I saw names like `CMA_RISK_DETECTION__SERVE` for self-hosted Claude Managed Agents and planned to add them to my pod's environment. Is that right?*

No. On Kubernetes and Docker Compose, risk detection settings belong in the server's settings file, not in variables. On Kubernetes, place them under `config` inside the `server` block that you already have.

Read each dot in a key as one level of nesting. For `risk_detection.serve` on Kubernetes, the path runs `server`, then `config`, then `risk_detection`, then `serve`. When the file already contains a section with the name you need, such as `console` for `console.timezone`, add the key to that section.

Editing the file isn't the last step: apply the change afterward.